**Memo to an analyst: why the count of Claude's output came out low**

You asked why your tally of documents that Claude produced in our Claude Enterprise chats is smaller than expected. Your script calls the Compliance API's Get chat messages endpoint and counts distinct `id` values in each message's `artifacts` array. That number leaves out four things.

First, it leaves out revisions. An artifact is a versioned document, for example code or Markdown, that the assistant wrote or updated in a response. Across assistant turns in one chat, the artifact `id` (like `claude_artifact_...`) stays fixed while every revision receives a fresh `version_id` (like `claude_artifact_version_...`). Counting `id` gives documents, and counting `version_id` gives revisions. Pick the one that you mean.

Second, files made through tool use belong to another array. A slide deck, PDF or spreadsheet that the assistant created with a tool is listed under `generated_files`. Keep it apart from `files`, which lists what the user attached, in the form that claude.ai stored it. On an assistant message, `files` can also include files that Claude gave the user from a session in the cloud.

Third, an artifact created in a chat can be a code artifact, which has the ID prefix `cart_` and never shows up in `artifacts`. You get these from the List code artifacts endpoint. That list does not name the chat that each one came from, so you can report them as a separate total but cannot take a per-chat breakdown from it.

Fourth, a report from Claude's Research feature can be missing from `artifacts`. When that happens the report's text is in the message's `content`, so look there before you conclude that no report was written.

Please label the current figure as "entries in `artifacts`" until the other sources are added.